**Archiving a Managed Agents session on Claude Platform on AWS**

*I tried reusing my api.anthropic.com bearer-token request on AWS. Is it the same call with a new host?*

The path is the same, but the Claude Platform on AWS example authenticates differently. The Archive Session request (Managed Agents beta) goes to a regional `aws-external-anthropic` host and is signed with AWS SigV4 using your access key pair. It also sends a session token and a workspace ID header:

```bash
curl https://aws-external-anthropic.$AWS_REGION.api.aws/v1/sessions/$SESSION_ID/archive \
    -X POST \
    -H 'anthropic-version: 2026-10-21' \
    -H 'anthropic-beta: managed-agents-2026-04-01' \
    --aws-sigv4 "aws:amz:$AWS_REGION:aws-external-anthropic" \
    --user "$AWS_ACCESS_KEY_ID:$AWS_SECRET_ACCESS_KEY" \
    -H "x-amz-security-token: $AWS_SESSION_TOKEN" \
    -H "anthropic-workspace-id: $ANTHROPIC_AWS_WORKSPACE_ID"
```

The region appears twice, once in the hostname and once in the `--aws-sigv4` value.